Capacity planning at a bike-share operator has reached the line for its maintenance agent, which will soon accept photos of broken docks. How much more memory should be reserved? Turning on the Files API (in preview) for self-hosted Claude Managed Agents calls for an extra 1 GiB. On Kubernetes, that amount is added in the `server` block of the server values file. Starting from the chart's default memory, the result is:

```yaml
server:
  resources:
    requests: {memory: 2560Mi}
    limits: {memory: 7Gi}
```

These figures assume the defaults, so an operator who has already changed the memory settings adds 1 GiB to its own values. On Docker Compose, the equivalent step is to check, before changing the configuration, that the host has 1 GiB of memory to spare.